The Claude assistant at a ferry operator looks up timetables through the company's MCP server and never installs any software. Its Go developer assumes that opening the network for one purpose opens it for both, and hesitates.

The two are independent settings. When a Claude Managed Agents cloud environment uses limited networking, the Anthropic Go SDK describes it with `anthropic.BetaLimitedNetworkParams`, which has a field for each: `AllowPackageManagers` for package managers and `AllowMCPServers` for MCP servers. Each takes an `anthropic.Bool(...)` value rather than a bare `true` or `false`.

For the timetable assistant, the `Networking` field inside `anthropic.BetaCloudConfigParams` reads:

```go
Networking: anthropic.BetaCloudConfigParamsNetworkingUnion{
    OfLimited: &anthropic.BetaLimitedNetworkParams{
        AllowPackageManagers: anthropic.Bool(false),
        AllowMCPServers:      anthropic.Bool(true),
    },
},
```

That configuration goes into the call to `client.Beta.Environments.New`. An assistant that needs both kinds of access sets both fields to `anthropic.Bool(true)`.